A junior faculty investigator has finished his draft paper and wants to submit it tomorrow. His department head reminds him that the company funding the trial gets to read it first.

The publication policy generated by Anthropic's clinical-trial-protocol skill (anthropics/healthcare repository) includes this sponsor review. The sponsor reviews the manuscript for two purposes: to ensure accuracy and to protect confidential information. The length is left as a placeholder to be specified, written as "Review period: [X] days (e.g., 30-60 days)", so 30-60 days is an example and not a fixed rule. The sponsor may also request delays for patent filing or confidentiality.

He should look up the number of days filled in for his own protocol, allow that time before submitting, and be aware that a delay request could come on either of those two grounds.